`--allow-scripts=@anthropic-ai/claude-code` is the npm flag that lets Claude Code's install script run. It matters because npm 12 and later skip install scripts by default: installing or updating Claude Code with npm 12 completes, yet the postinstall step that places the native binary never runs. For a global install, close Claude Code and reinstall the latest version:

```bash
npm i -g @anthropic-ai/claude-code --allow-scripts=@anthropic-ai/claude-code
```

If your organization restricts install scripts, ask before running this command.